Customers of a bookkeeping app stare at an empty progress panel while the agent reconciles a year of invoices. The work is advancing, but almost no text from the agent shows up.

The app uses a Claude Managed Agents session created with `async_tools={"type": "enabled"}`, in which the agent starts scripts that make tool calls. Text in a response that also starts a script, or waits for one, might have no `agent.message` event, so a panel fed by those events can stay blank.

To make a report more likely while scripts are open, send a message that asks for one. A "How's it going?" button can do this with the Python SDK:

```python
client.beta.sessions.events.send(session.id, events=[{
    "type": "user.message",
    "content": [{"type": "text", "text": "Report your progress on the invoices."}],
}])
```

The request raises the odds of a report but doesn't guarantee one.